# Evaluation memo: trialing Claude in a Java, Go and Ruby shop, late June 2025

**Situation.** A logistics company ran one chat feature on an OpenAI integration and wanted to compare Claude models before writing new services.

**First trial: the compatibility endpoint.** Anthropic launched an OpenAI-compatible API endpoint on February 27, 2025. Testing a Claude model in the existing integration took three edits: the API key, the base URL and the model name. The layer supported core chat completions functionality, which matched the chat feature under test.

**New services: the official SDKs.** All three of the company's languages had a stable client library by the end of May 2025.

| SDK | Beta | First stable release |
|---|---|---|
| Java | January 31, 2025 | March 31, 2025 |
| Ruby | April 9, 2025 | May 21, 2025 |
| Go | March 31, 2025 (from alpha) | May 22, 2025 |

**Prompt drafting in the Claude Console.** Temperature, the setting that governs randomness in output, defaulted to 1 for new Console prompts from February 24, 2025, up from 0, for consistency with the API default. Prompts saved before that date were left unchanged, so an older saved prompt needed its temperature checked before any comparison.

**Monitoring the trial.** The engineers held the Developer role in the Console. That role had allowed the Usage page but not the Cost page until June 23, 2025, when the Cost page was opened to it. The Usage page had gained minute-level and hour-level granularity on May 22, 2025, along with rates of 429 errors, the status returned for rate limit errors.